Blocking an entire host is the more dependable choice when restricting what Claude in Slack can reach, and it is also the starting state: every HTTP method and path is covered by a newly created Claude Tag domain block. If only part of a host should be blocked, a regular expression like `^/api/npm/` narrows the block to matching paths. Such expressions go in **Path patterns (optional)** under **Advanced**, a field best left blank whenever a whole-host block is workable.